Anthropic's Small Business plugin for Claude sorts its 44 skills into seven groups: Finance (12), Sales & leads (8), Marketing (8), Customers & proposals (4), Operations & hiring (5), Briefings (2) and Setup & building (5). Eleven of the skills, close-month and plan-payroll among them, are workflows. A workflow here chains other skills together and has an approval checkpoint at every step.